# Worked example: reading a Get Service Account response

An administrator has the ID `svac_01SDCCSbTxrXDpWc1phhtcfK` in a note and wants to know what it refers to. The `svac_` prefix marks it as a Claude API service account ID, meaning the ID of a named non-human identity in the organization. She passes it as the path parameter `service_account_id`, a string, to the beta Get Service Account endpoint, authenticating with an `org:admin` OAuth access token rather than an Admin API key, which the endpoint does not accept.

The endpoint returns a `BetaServiceAccount` object. A sample 200 body looks like this:

```json
{
  "id": "svac_01SDCCSbTxrXDpWc1phhtcfK",
  "archived_at": "2019-12-27T18:11:19.117Z",
  "archived_by_actor_id": "archived_by_actor_id",
  "created_at": "2024-10-30T23:58:27.427722Z",
  "created_by_actor_id": "created_by_actor_id",
  "description": "description",
  "name": "ci-deploy-bot",
  "organization_role": "admin",
  "type": "service_account",
  "updated_at": "2024-10-30T23:58:27.427722Z",
  "updated_by_actor_id": "updated_by_actor_id"
}
```

She works through it in order:

1. `id` repeats the value from her note, so the lookup found the account that she asked for.
2. `type` is `"service_account"`, which agrees with the prefix.
3. `name` is `"ci-deploy-bot"`, which answers her question about what the ID refers to.
4. `organization_role` is `"admin"` for this sample account.
5. `description` holds only placeholder text here.

The remaining six fields are `created_at`, `updated_at` and `archived_at`, each with a matching actor field: `created_by_actor_id`, `updated_by_actor_id` and `archived_by_actor_id`. In this sample the three actor fields contain placeholders that simply repeat the field name.